Noor, a platform architect at a retailer, needs a way of granting access that the standard sign-in flow for her company's Model Context Protocol (MCP) servers does not describe. Her first plan is a private header scheme that only her own clients would understand.

A better first move is to check the MCP authorization extensions. According to the MCP authorization specification (version 2026-07-28), several extensions define additional authorization mechanisms beyond the core protocol. They share four properties: they are optional to adopt, additive to core behavior, composable with one another, and versioned independently when needed.

The supported extensions are listed in the MCP Authorization Extensions repository:

```
https://github.com/modelcontextprotocol/ext-auth
```

Noor reads through that list to see whether an existing extension defines the mechanism she needs. If one does, her team can adopt it, since extensions add capabilities while preserving core protocol behavior.